**`not_captured` and `stored_copy_unavailable` (Safety Cases API)**

These two values of `details.content_unavailable_reason.type` tell you why Anthropic can't return a flagged message's text. `not_captured` means that no copy was stored. `stored_copy_unavailable` means that Anthropic can't return the stored copy. In both cases `details.content` is `null`, and `details.model` can be `null` too. Your own logs of message IDs are what you use to investigate the message.